# Choosing a Route to Spliced and Unspliced Counts for veloVI

RNA velocity needs two counts per gene: unspliced RNA (newly transcribed, with introns) and spliced RNA (mature mRNA, introns removed). Their ratio shows whether a gene is being upregulated or downregulated, and modeling them yields an estimate of a cell's future state. The veloVI reference in the scvi-tools skill, part of the bio-research plugin in Anthropic's knowledge-work-plugins repository, gives two ways to produce these counts. In the code below, `scv` is scvelo and `sc` is scanpy.

**If you are starting from BAM files in Cell Ranger output,** run velocyto. The result is a loom file containing spliced and unspliced layers.

```bash
velocyto run10x /path/to/cellranger_output /path/to/genes.gtf
```

```python
adata = scv.read("velocyto_output.loom")
```

**If speed matters,** the reference offers kb-python (kallisto|bustools) as a faster alternative. Its example command takes two FASTQ files, and the result is read as an h5ad file.

```bash
kb count \
    --workflow lamanno \
    -i index.idx \
    -g t2g.txt \
    -c1 spliced_t2c.txt \
    -c2 unspliced_t2c.txt \
    -x 10xv3 \
    -o output \
    R1.fastq.gz R2.fastq.gz
```

```python
adata = sc.read_h5ad("adata.h5ad")
```

After loading, the counts are found in `adata.layers["spliced"]` and `adata.layers["unspliced"]`.

**If you already have a processed h5ad file and a separate loom file,** read both and merge the velocity data into the processed object:

```python
ldata = scv.read("velocyto.loom")
adata = sc.read_h5ad("processed.h5ad")
adata = scv.utils.merge(adata, ldata)
```